A `scan_unavailable` reason on a plugin version's content scan in the Claude Plugins API calls for repeated checks, but the checks need an end. Pick a limit of your own, such as 1 hour. On reaching it, look at the plugin's scan history. If no version has ever had a `pass` or `warn` scan, get a new scan. If one has, try again later. With the `ce-plugins-2026-09-01` beta, the value uses hyphens in place of underscores.